To be forgiving, a survey tool's developer lowercases and trims the log name before comparing it. The same script trusts any signed summary bundled with a proof response.

Both habits break verification of the Access Transparency transparency log (beta). The first line of a checkpoint, the log's signed statement over its entries, is the origin. The verifier derives the expected value, `axt.anthropic.com/<your organization UUID>`, and compares the two byte for byte before checking signatures or anything else. Any difference means immediate rejection.

An inclusion proof, which shows that one event is in the log, can arrive with a checkpoint other than the one the verifier holds. That checkpoint goes through the same origin and signature checks. It must also be linked into the verifier's history with a consistency proof, which shows append-only growth, before anything is verified against it.